While reading old logs, a support engineer called Amara finds an identifier that her team recorded for a list, and she wants to look at that single version instead of browsing all of them.

Get Eligibility List in the Claude API's beta User Profiles area does this. It reads one version of an eligibility list, chosen by the ID placed in the path:

```
GET /v1/user_profiles/eligibility_lists/{eligibility_list_id}
```

Amara replaces `{eligibility_list_id}` with the value from the logs. This differs from List Eligibility Lists, which returns a list's versions newest first, and from Download Eligibility List, which adds `/content` to the path to fetch the version's file. Her request is possible only if her employer is a platform that Anthropic has approved for this.